**One turn of work in Claude Managed Agents, read through its events**

Between receiving a user's message and handing control back, an agent in Claude Managed Agents leaves a trail of events that a client can read from the session's stream.

Model inference is bracketed by two markers. `span.model_request_start` says that inference began, and `span.model_request_end` says that it completed. An `agent.thinking` event shows that the agent is thinking. It is a progress signal only and holds none of the thinking content. The words that the agent produces for the user arrive in `agent.message`.

Tool activity comes in pairs of call and result. A built-in tool from `agent_toolset_20260401` produces `agent.tool_use` and then `agent.tool_result`. A tool reached over MCP produces `agent.mcp_tool_use` and then `agent.mcp_tool_result`. Both call events include `evaluated_permission`, whose value is `allow`, `ask` or `deny`, and they usually include `evaluation` as well.

If the conversation context is compacted along the way, `agent.thread_context_compacted` records it.

The work stops at `session.status_idle`, which covers three situations. The agent may be waiting for the next `user.message`. It may be blocked until the client sends a `user.custom_tool_result` (the output of a custom tool call) or a `user.tool_confirmation` (approval or denial of a paused call). Or the session may be paused because its budget cap was reached. The `stop_reason` attached to the event explains which case applies. Sessions that use async tools differ in one respect: a call can be waiting on the client even though no idle event was emitted.